**When exactly does a new deployment budget kick in?**

With the next session the deployment fires. In Claude Managed Agents (beta, `managed-agents-2026-04-01`), a scheduled deployment's `budget` is a spending cap that gets copied onto each session at fire time, and from then on that session behaves like any other budgeted session. Suppose a session fires at 9:00 with `amount` set to `"1000"` (cents, so $10), and at 9:20 you change the deployment to `"300"` ($3). The session already running keeps its $10 cap, and the next one to fire gets $3. To change the cap on the running session, update that session itself.